**`/add-dir <path>` in Claude Code**

The Claude Code command `/add-dir` takes a required path and adds that location as a working directory for file access. While you type a partial path, Claude Code shows matching directory suggestions, and pressing `Tab` accepts one. There are two limits. Most `.claude/` configuration in the added directory isn't discovered, and most network paths, such as `\\server\share`, can't be added.

```
/add-dir <path>
```